**`claude setup-token`, `/install-github-app` and organization checks**

`claude setup-token` and `/install-github-app` enforce only one of Claude Code's two login keys, `forceLoginMethod`, which governs the login method. They do not enforce `forceLoginOrgUUID`, the key that lists the permitted organization, so either command can mint a token in a different organization. Logins through the terminal, the VS Code extension and the Agent SDK behave differently: they verify `forceLoginOrgUUID` for claude.ai account logins.